**Comparison: two `limits` arrays that look alike but answer different questions**

The Claude Rate Limits API, part of the Admin API, returns workspace entries in one shape from two calls. One is the workspace list endpoint, `/v1/organizations/workspaces/{workspace_id}/rate_limits`, called with `include_inherited=true`. The other is the update that sets or clears a workspace's overrides, meaning the values it stores in place of the organization's.

*Shared shape.* An update returns a single object built like one item of the list endpoint's `data`: `workspace_id`, `rate_limit_id`, `type` (always `workspace_rate_limit`), `group`, `models` and `limits`. A limit inside it has four fields: `type`, `value`, `org_limit` and `source`.

*The inherited listing answers "what applies?"* A limiter type, such as `requests_per_minute`, gets one row in a group's entry if the organization has a value for it on that group or the workspace overrides it. The stored override takes that row when there is one; otherwise the organization's number does. Entries can therefore be mixed. Rows with `source` `{"type": "workspace"}` are overrides, and rows with `{"type": "organization"}` are inherited, with `value` equal to `org_limit`.

*The update response answers "what is still overridden?"* It has no inherited rows. After an update on the Claude Opus 5.5 group sets `requests_per_minute` to 2000 and clears `input_tokens_per_minute`, it contains:

```json
"limits": [
  {
    "type": "requests_per_minute",
    "value": 2000,
    "org_limit": 4000,
    "source": { "type": "workspace" }
  }
]
```

The cleared type has dropped out, and with no overrides left the array would be empty. A type missing here is inherited from the organization, not unlimited, so code that needs every applicable number reads the inherited listing. Updates are not available on Claude Platform on AWS.